**Say I've been using the Configure Memory plugin for a while and want to fix a wrong entry, or cut Claude off entirely. Where do I do that?**

Both can be done at configure.dev. There you can see, edit or delete anything in your Configure profile, the memory that the Configure Memory plugin in the Claude marketplace lets Claude read, search and save to. The same site is where you disconnect Claude from Configure. Inside a chat, Claude can delete a memory that it saved if you change your mind, while configure.dev gives you access to everything in the profile, including the ability to edit entries.